**Am I right that PaidSync's consent skill for Google Tag Manager looks at whether consent defaults are set before any tags fire?**

Yes. The `gtm-consent-mode-check` skill, part of the Google Tag Manager Skills by PaidSync.ai plugin in the Claude marketplace, checks Consent Mode v2 in a Google Tag Manager container. According to PaidSync's listing, one of its checks is that consent defaults are set on Consent Initialization before any tag. It also covers all four consent types, among them `ad_storage`, `analytics_storage` and `ad_user_data`. The plugin's skills work from your container export or live through the bundled PaidSync connector.